# How to Inspect a Workbook with pandas Under the xlsx Skill

Reading or analyzing data is one of five uses listed for the `xlsx` skill, which belongs to the Excel demo agent in Anthropic's `claude-agent-sdk-demos` repository (`excel-demo/agent/.claude/skills/xlsx/SKILL.md`). The others are creating spreadsheets with formulas and formatting, modifying existing ones while preserving formulas, analysis and visualization in spreadsheets, and recalculating formulas. The skill handles .xlsx, .xlsm, .csv, .tsv and similar files.

**Step 1: Load the data.** For data analysis, visualization and basic operations, the skill recommends the Python library pandas. By default `read_excel` reads the first sheet, and `sheet_name=None` returns every sheet in a dict.

```python
import pandas as pd

df = pd.read_excel('file.xlsx')
all_sheets = pd.read_excel('file.xlsx', sheet_name=None)
```

**Step 2: Look at it.** Call `df.head()` for a preview, `df.info()` for column info and `df.describe()` for statistics.

**Step 3: Write a file.**

```python
df.to_excel('output.xlsx', index=False)
```

**Step 4: Put calculations in as formulas.** The skill shows computing `df['Sales'].sum()` and storing the result in `B10` as the wrong approach. Its correct examples assign formula strings to the cells of a worksheet object called `sheet`:

```python
sheet['B10'] = '=SUM(B2:B9)'        # total
sheet['C5'] = '=(C4-C2)/C2'         # growth rate
sheet['D20'] = '=AVERAGE(D2:D19)'   # average
```

**Step 5: Recalculate.** Formula values are recalculated with the `recalc.py` script, and that script depends on LibreOffice. The skill tells Claude to assume an installation exists; the script sets up LibreOffice's configuration automatically on first run.